**Q: I dislike panels that pop up uninvited. Am I right that Replay Theater's pane stays closed until I ask for it?**

You are. The Replay Theater mod for Claude Code, as built, opens its pane only on request, either with the `/replay` command or with the Replay button. At the end of a turn with file edits it shows just a one-line hint above the prompt:

```text
▶ Replay: 5 edits (press r)  [ Replay ]
```

This was a change from the original concept. The idea that Claude first wrote for the mod had the pane open by itself after each turn, and the built version replaced that behavior with the hint.